**Will Anthropic train on my emails if I connect Gmail to Claude? I'm on Pro.**

Anthropic does not train its models on the data that comes through Claude's Gmail, Google Drive, or Google Calendar connectors. One exception can apply to you. On consumer products, such as Claude Free, Pro, Max, Ultra, and Claude Code used with those accounts, you may have chosen to let your chats and coding sessions be used for model training. If you did, two things may be used to improve the models: content that you copy and paste from Gmail, Drive, or Calendar, and Claude's responses that include specific information from those connectors. Check that training choice if the exception matters to you.